An organization looking for recurring workflows that should become skills, or for rules that belong in its code repository, can find both named in a single list of recommendations. The list is part of smart reports, the Claude Enterprise feature in which Claude reads a sample of a team's transcripts and groups the work into workstreams with the spend for each.